Bash and file operations are two of the built-in tool categories in Claude Managed Agents, Anthropic's managed agent harness in beta. The Bash tool runs shell commands in the sandbox. The file operation tools cover five actions on files in that same sandbox: read, write, edit, glob and grep. The sandbox is where a session runs, and it is either an Anthropic-managed cloud sandbox or a self-hosted one on your own infrastructure.